The seat-pricing rules of an independent cinema sit in one Python file that the box office depends on every evening. The owner's developer wants Claude to adjust it, but has no way back if a change turns out wrong.

The plan is to use `claude-sonnet-5-6` with Claude Platform's text editor tool (`str_replace_based_edit_tool`, type `text_editor_20250728` for Claude 4 and later models). It is a client-side tool: Claude asks for commands such as `str_replace`, `create` and `insert`, and the developer's Python handler applies them to real files. Recovery therefore belongs in the application. It should have a backup system that copies a file before Claude is allowed to edit it, especially for important or production code like these pricing rules.

Location matters too. The backup directory should be outside the directories that Claude can edit: if the editable root is `/srv/cinema/app`, the copies go somewhere like `/srv/cinema/backups`.